**Checking what Claude has saved for one workspace or channel**

Claude Tag stores what it saves in memory files, kept for each workspace and for each channel that has its own memory. To review the files for a particular one, start under Claude's access, go to the Channels tab, and open the page for that workspace or channel. Then open the page's ⋯ menu. If the menu includes the option, select View memory files.